Does an organization need one specific vendor's workload identity product to federate with the Claude API? It does not. Anthropic accepts any implementation that produces OIDC-compatible JWT-SVIDs (signed JSON Web Tokens carrying a workload's identity), so a commercial issuer qualifies on the same terms as an open-source one. What these products share is conformance to the CNCF's workload identity standard, SPIFFE, whose open-source reference implementation is called SPIRE. The Anthropic feature that trusts their tokens is Workload Identity Federation (WIF).